If an organization admin revokes a member's trusted devices, signing that member out of every active session, the Compliance API activity feed shows `org_user_trusted_devices_revoked`. Adding a Microsoft Purview sensitivity label to the organization's blocked-label list, or taking one off it, shows as `org_purview_sensitivity_label_updated`. Toggling the magic link second factor is `org_magic_link_second_factor_toggled`. Creating, changing or deleting an IP restriction is `org_ip_restriction_created`, `org_ip_restriction_updated` or `org_ip_restriction_deleted`. Use these values in `activity_types[]` on `GET /v1/compliance/activities`.